**Turning down an MCP server's request for input from a hook**

An MCP server's mid-task request for user input can be refused in Claude Code before the user is asked anything. A hook that finishes with exit code 0 after printing the following JSON causes the server to get `decline`:

```json
{"hookSpecificOutput": {"hookEventName": "Elicitation", "action": "decline"}}
```

If the server should be told `cancel` instead, the hook swaps the value for `"action": "cancel"`. Both outcomes are set through the `action` field in the output of an Elicitation hook, the Claude Code event that handles these requests.